Two parties can make decisions about an end customer on Claude Platform, and each has its own place on the user profile. What you decide, for instance that the account is suspended, is recorded in `external_user_details.account_status`. What Anthropic decides appears in fields that you can't write. A request that creates or updates a profile is rejected with status `400` when its body contains one of them, namely `enforcement_status` or `enforcement_actions`.